**`claude --bg` and workspace trust**

`claude --bg` starts a Claude Code background session. Before starting or restarting a background session, Claude Code checks workspace trust for the directory the session runs in.

```bash
claude --bg
```

In a directory you haven't trusted, the result depends on where the command runs. From a terminal, the trust dialog appears and the session starts once you accept it. From a script, or anywhere else a dialog can't appear, the command exits with a `Workspace not trusted` error.